Recording and reading are separate for the events that log Anthropic employees viewing covered content. Recording carries on whatever the state of the Compliance API. Reading works only while that API is on. An organization that disables it therefore loses access for the time being but creates no gap in the record, and re-enabling it makes the Activity Feed serve those events again. The feature producing them is Access Transparency.